**Getting a mod's noun types into an outside plugin**

A plugin developed outside the anthropics/claude-code repository may rely on a noun, a member of the `$` object, that one of Claude Code's mods adds. Mods are plugins built around a hooks module, and each keeps its noun's types in a contract file, `types/index.d.ts`. The Claude Code engine places that contract in the outside plugin's `.claude-plugin/types` folder, next to `claude-code/`. The plugin asks for this by naming the mod in its `plugin.json`, under `dependencies`.